A radio station's playlist agent files its saved notes under `/shows/` and `/shows-old/`. The developer, building a producer dashboard, wants only current shows and gets a `400` error after asking for two levels of nesting.

The call is list memories (`GET /v1/memory_stores/{memory_store_id}/memories`) for Claude Managed Agents memory stores, a beta feature that keeps text documents across sessions. `depth` caused the error. It has two valid settings: `1` for immediate children only, and `0` or omitted for the whole subtree. Anything else, including `2`, returns `400`.

`path_prefix` selects the directory. It must end with `/` and matches whole path segments, so `/shows/` leaves out everything in `/shows-old/`, just as `/notes/` excludes `/notes-archive/todo.md`. In Python:

```python
page = client.beta.memory_stores.memories.list(
    store.id,
    path_prefix="/shows/",
    depth=1,
)
```

To reach deeper notes, omit `depth`.